**Q: Writing our runbook for enabling Enterprise Frontier Safeguards. Does every customer get the health information checkbox, or only some?**

Only some. On Claude Models on Google Cloud (Anthropic managed), this extra step applies to an organization that already has access to Enterprise Frontier Safeguards (EFS, in beta) and has both a Legacy Zero Data Retention (ZDR) arrangement and a Business Associate Agreement (BAA) with Anthropic.

For such an organization, the Claude Console shows a checkbox about protected health information (PHI), and it's required. It appears each time EFS is turned on for a workspace, so the runbook should list it as a per-workspace step. EFS isn't a HIPAA-eligible service and isn't covered under your BAA, so don't send PHI to a workspace that uses it.